**Memo to a new platform engineer: what to settle before your first federated Claude workload**

You asked how our services authenticate to Claude without static keys. They use Workload Identity Federation (WIF): a workload presents a signed JWT from an OpenID Connect (OIDC) identity provider, and Anthropic returns a short-lived access token tied to a service account, which is a named non-human identity in our Anthropic organization.

Start by finding out which endpoint the workload calls. WIF setup is meant for direct calls to the Claude API. A workload that reaches Claude through a cloud platform's own endpoint authenticates with that platform's credentials. Claude Models on Google Cloud (Anthropic managed) is one such case, and it takes Google Cloud credentials.

For a direct caller, confirm three things. You hold the admin role in the Anthropic organization. The identity provider is OIDC-capable and exposes a reachable JWKS endpoint (its public signing keys), or, if the cluster is air-gapped, you have a JWKS document to paste. Finally, the workload can actually obtain an identity token from that provider.

Then go to `platform.claude.com/keys/workload-identity` in the Claude Console and select **Connect workload**. This wizard creates the issuer, the service account and the federation rule in one flow and verifies the connection end to end. For scripted management, use the Admin API, which has reference pages for service accounts, federation issuers and federation rules.

Please also schedule time with whoever runs the identity provider. A short token lifetime limits how much harm a leak does, but WIF alone is not a complete security solution, and its strength is capped by the provider that signs the JWT. We pair it with that provider's workload identity binding, conditional access and audit logging for defense in depth.